**Design note: an "Allow requests again" button for an internal admin tool**

*Context.* Our Claude Enterprise administrators want a button that lifts a Connector Request Block, so that members may ask for a directory connector again. The button will call the Claude API's Delete Connector Request Block endpoint, `DELETE /v1/organizations/connector_request_blocks/{directory_connector_id}`. It belongs to the beta Connectors API, which is limited to Claude Enterprise organizations and is unavailable both to Claude Platform (Claude Console) organizations and to organizations with HIPAA readiness enabled.

*Label.* The button reads "Allow requests again" because that is all the call accomplishes. We rejected "Enable connector", since deleting a block leaves the connector not enabled. The confirmation text also tells the administrator that members already waiting on the connector will continue to wait.

*Success handling.* A successful deletion returns HTTP 200 and a `BetaDeletedConnectorRequestBlock` object with two fields:

```json
{
  "directory_connector_id": "directory_connector_id",
  "type": "connector_request_block_deleted"
}
```

The tool checks that `type` equals `connector_request_block_deleted`, its only value. It then uses `directory_connector_id`, the `mcpd_`-prefixed ID of the connector whose block was removed, to clear the "blocked" marker from the matching row. It leaves the displayed list of waiting members as it was, because the call did not change it.

*Error handling.* On failure the tool shows the HTTP status and, where present, the value of `error.details.error_code` from the response body. The endpoint-specific code to plan for is `sandbox_egress_restricted`, returned with status 403. A fallback branch handles the general HTTP errors that any method can return.